**The `end_turn` stop reason in the client's final line**

`end_turn` is the stop reason that marks a finished turn in the Python client from the async tools tutorial for Claude Managed Agents (beta). That program runs a slow `deploy` custom tool in the background while it messages the agent. When a `session.status_idle` event carries this stop reason type, the handler below writes `Session idle: end_turn` as the last line and leaves the loop:

```python
case "session.status_idle":
    if event.stop_reason.type != "requires_action":
        print(f"Session idle: {event.stop_reason.type}")
        break
```